Cortex is the Claude-powered interface in ADX Studio, Netomi's Agentic Digital Experience product, which adapts a brand's website to each customer as they browse. According to Netomi President Justin Wexler, digital teams use Cortex for three things: to direct the intelligence behind the site, to explore how it behaves in different circumstances, and to refine their priorities over time.